`claude-fable-5-2-fast` is the Microsoft Foundry model ID for Claude Fable 5.2 in fast mode, and it shows the pattern used there: fast mode has separate model IDs ending in `-fast`. Fast mode itself is the configuration that yields up to 2.5x higher output tokens per second from the same model. To use it on Microsoft Foundry, send Messages API requests to a deployment of the fast mode model and leave the `speed` parameter out of the request. Claude Fable 5.2 has fast mode on Microsoft Foundry (hosted on Anthropic).